**What bounds a web tool that has no domain list?**

Under `limited` networking in Claude Managed Agents (beta), a web tool configured without `allowed_domains` returns pages and results only from hosts the environment already permits. If the environment permits none, searches and fetches both yield nothing. Widening the environment to fix that has a side effect: each added host becomes reachable by sandbox code as well. Set `allowed_domains` on the tool regardless. The environment list behind this behavior is `allowed_hosts` (Java and PHP `allowedHosts`, C# and Go `AllowedHosts`).